SignWell is a plugin in the Claude marketplace on claude.com. Its listing describes it as a "Model Context Protocol server that orchestrates SignWell's e-signature workflows." Model Context Protocol is commonly abbreviated MCP. According to the listing, the server covers four kinds of action on documents and templates: creating them, sending them, tracking them, and managing them. The listing page carries an "Add to Claude" link.